**CLAUDE.md loading in Claude Code**

CLAUDE.md is the file that gives Claude persistent context in Claude Code, such as project conventions and "always do X" rules. The files at the managed, user, and project levels load at session start. Their content then stays in every request for the rest of the session, so each line of these files carries a context cost on every request, not only on the first one.